**Q: I've always written narrow, single-purpose functions. For my Claude agent I planned one dedicated tool per task the user might request. That's the safest design, right?**

For agents, the guidance points the other way. The key insight for building effective agents with the Claude API is to provide reasonably abstract tools, meaning generic and flexible ones, instead of hyper-specialized ones. An agent gives Claude a goal and a set of tools and leaves the combining to Claude.

Claude Code demonstrates the principle. It has generic tools like `bash` (run any command), `read` (read any file) and `edit` (modify files), and it has no "refactor code" or "install dependencies" tool. Claude works out how to do those jobs with the basic tools, which covers scenarios that its developers never explicitly planned for.